A wrong implementation should not be able to pass, which is why tests in the Anthropic SDK for Python exercise the negative branch as well as the positive one. Any change in behaviour needs a test that is red without the change and green with it. The SDK also has paired parts, called twins: sync and async clients, beta and stable modules. Each side of each pair needs coverage. The repository's `CLAUDE.md` guide sets out these requirements under "What to test".